**Q: Can Cowork draft briefs automatically when I drop in a new regulation, even with my laptop shut?**

Automatically, yes, but a local folder needs the computer on and awake with the Claude desktop app open. Create `Regulatory/Watch` next to `Regulatory/EU-AI-Act` and give Claude access to `Regulatory`. Then open **Scheduled** in the sidebar or ask Claude Cowork:

```
Set up a scheduled task for weekdays at 9am: check Regulatory/Watch for any new file, run /applicability-brief on it against our product descriptions and policies in Regulatory/EU-AI-Act, and write the applicability brief and action table to a subfolder named for the regulation.
```

Here `/applicability-brief` is a custom skill you save beforehand. The task runs each weekday at 9am on any new file in the watch folder.